The Browser Automation Demo in Anthropic's claude-quickstarts repository lets Claude control a browser through Playwright, and its README covers what to do when browser actions fail. It points out that some websites may have anti-automation measures. It recommends trying simpler websites first to test functionality, and looking at the browser view to see what is happening.